**Q: A teammate told me Claude Plugins API calls fail unless the beta header is set. Is that right? I'd like to drop it from our upload script.**

The header is optional. The Plugins API, which is available to Claude Enterprise organizations only (and not to those with HIPAA readiness enabled), accepts this header but does not require it:

```
anthropic-beta: ce-plugins-2026-09-01
```

Removing it comes with one condition: a request that leaves out that beta header must send the `anthropic-version` header. For a call such as Create Plugin (`POST /v1/organizations/plugins`), you can therefore keep `anthropic-beta: ce-plugins-2026-09-01`, or delete it and make sure `anthropic-version` is present. Omitting both headers is the combination to avoid.